`timed out`, `Anthropic returned an error` and `Anthropic asked it to retry shortly` are causes that Claude Code may report when a session can't start because required organization settings didn't load. All three have the same remedy: let the dialog retry, or run the command again later. If the problem keeps happening, check status.anthropic.com.